The gotchas file of the outreach-composer skill, in Anthropic's Small Business plugin, warns against the compliment opener. It calls "I've been following your work and I'm impressed by what you're building" the most recognizable line in cold email: everyone sends it, so it signals a mass send in the first sentence and nothing after it gets read. The skill prefers opening with a specific fact about the prospect. Its stated principle is "A fact beats a compliment," and it adds that a fact proves someone actually looked.